**Q: I'm wiring Zoom Phone into our product with Claude's help. Is there anything in Anthropic's plugin repo that covers the phone side specifically?**

Yes. The partner-built Zoom plugin in Anthropic's knowledge-work-plugins GitHub repository includes a skill named `build-zoom-phone-integration`, written as `/build-zoom-phone-integration`. It is a reference skill for Zoom Phone, meant to be used after the work has been routed to a phone workflow. Its description lists the jobs it supports: implementing OAuth, Phone APIs, webhooks, Smart Embed events, URI schemes, CRM or CTI dialers, or call handling automation. The skill file is at `partner-built/zoom-plugin/skills/phone/SKILL.md`, and it points to Zoom's official Phone documentation at https://developers.zoom.us/docs/phone/.